**Decision Guide: Which ID and Credentials Go into a Zoom RTMS Signature?**

Zoom RTMS streams media from meetings, webinars and Video SDK sessions to a developer's server, and its WebSocket handshakes carry a signature. The formula is the same for all three products, but two inputs depend on the product and the app type. The choices below follow the RTMS connection architecture guide of the partner-built Zoom plugin in anthropics/knowledge-work-plugins.

**1. Which product is being streamed?**

- A meeting: sign with `meeting_uuid`.
- A webinar: sign with `meeting_uuid` too. The guide flags as important that webinars do not use `webinar_uuid`.
- A Video SDK session: sign with `session_id`.

**2. Which type of app is connecting?**

- General App: `clientId` holds the OAuth Client ID, and `clientSecret` holds the OAuth Client Secret.
- Video SDK App: the SDK Key goes in `clientId`, and the SDK Secret goes in `clientSecret`.

**3. Does one code path serve several products?**

If so, the guide's generic approach picks whichever ID is present, trying `meeting_uuid` first and falling back to `session_id`:

```javascript
const idValue = payload.meeting_uuid || payload.session_id;
const message = `${clientId},${idValue},${streamId}`;
const signature = crypto.createHmac('sha256', clientSecret)
  .update(message)
  .digest('hex');
```

Whatever the answers, the message keeps one order: client ID first, the meeting or session ID second, the stream ID third, with commas between them. That string is run through SHA-256 HMAC using the client secret as key, and the result is hex-encoded.